**Glossary for the Claude Admin API's IP allowlist endpoints (beta)**

These terms appear when calling `GET` and `POST` on `/v1/organizations/ip_allowlist`. Both calls return the same kind of object.

**`type`.** The object's label, `"ip_allowlist"`.

**`ip_ranges`.** The address ranges on the list. It appears in every response and is a required field on a write.

**`ip_ranges_version`.** A string that identifies one stored list, such as `09b7842f4c2732d8848f1d4c2fa72b037903aaa8568c48d3db55a3c7bed395a8`. A write must include it next to `ip_ranges`, using the value from the preceding read.

**409 response.** The result of a write whose version no longer matches the stored list and which would change that list. Nothing is saved. The remedy is a new read, the same change applied to what that read returns, and a new write.

**`enforcement`.** The state of the allowlist. When the allowlist is off, the value is:

```json
{ "type": "disabled" }
```

When it is on, `type` is `enabled`, as in this example:

```json
{
  "type": "enabled",
  "admin_access": { "type": "any_address" }
}
```

**`admin_access`.** The part of `enforcement` that shows where the people who manage an enabled allowlist can open its settings page. Check it before the first write through the API to confirm that there is a way back in if the write goes wrong.

**Allowlist limits.** The limits that apply to allowlist entries. They affect removals, because once a range that is over the limits has been taken off the list, it can't be added back.